**I usually give every agent the same broad "you are a senior engineer" prompt. Fine for specialists in a Claude Managed Agents team?**

Specialists in a Managed Agents (beta) multiagent session call for the opposite: a narrow `system` prompt that fixes the agent's scope and the format of its report to the lead.

A concurrency reviewer is told to review only the files it is pointed at, to give each finding as file:line along with the interleaving that triggers it and a suggested fix, and to say plainly if it found none. A test writer's prompt, as a Python argument to `client.beta.agents.create`:

```python
system="Write focused tests for the behavior you are given, run them with the command you are given, and report pass/fail, the relevant output, and the paths of files you added. Do not edit non-test code; if the code under test looks wrong, report that instead.",
```

Suspect non-test code is reported, not changed.